# Onboarding letter: add to the conversation, don't rewrite it

Welcome to the agents team. Our services use the Claude SDK tool runner, a beta helper that executes tools and repeats requests until the task ends. You will soon want to alter a run in progress, so here is how we think about it.

Changes that affect what comes next are generally available. You can adjust the output token limit mid-loop. In Ruby that is `runner.params.update(max_tokens: 2048)`. Depending on the SDK, you can also append messages, retry a turn, or edit a tool result before it is sent for the first time.

Instructions and tools have their own route, open only on models that support mid-conversation system messages and tool changes. For new instructions, take over the message history and append a system message after the turn's tool results. For a different toolset, call `add_tools()` or `remove_tools()`. TypeScript and PHP spell them `addTools()` and `removeTools()`, Java uses `addTool()` and `removeTool()`, and C# and Go use `AddTools()` and `RemoveTools()`. Both helpers require a runner created with the `inline-tools-2026-09-15` beta, on a platform that accepts it.

Edits to material already sent are the ones to avoid. One obstacle is the message thread, which the runner uses by default where threads are available. On a thread the system prompt, the tools, and the fixed parameters can't be edited, unless you create the runner without a thread. The other obstacle is preserved thinking. On models that have it, changing the system prompt, the tools, or an earlier message invalidates the later thinking blocks, and the next request can return a 400 error even though you never asked for thinking.